`sendEmailTool` below is a complete deniable tool for the beta tool runner in the Claude API's Go SDK. Its handler checks approval first, then sends, then reports success.

```go
sendEmailTool, err := toolrunner.NewBetaToolFromJSONSchema("send_email", "Send an email",
    func(ctx context.Context, input SendEmailInput) (anthropic.BetaToolResultBlockParamContentUnion, error) {
        if !approved(input.To) {
            return anthropic.BetaToolResultBlockParamContentUnion{}, fmt.Errorf("denied by the user: %s", input.To)
        }
        if err := sendEmail(input.To); err != nil {
            return anthropic.BetaToolResultBlockParamContentUnion{}, err
        }
        return anthropic.BetaToolResultBlockParamContentUnion{
            OfText: &anthropic.BetaTextBlockParam{Text: "sent to " + input.To},
        }, nil
    },
)
```

`SendEmailInput` is a struct with a required `To` string. `approved` and `sendEmail` belong to the application, and `approved` must be safe to call in parallel.